**Would an oversized request or a mistyped ID just come back as a 400?**

*I've been lumping every client-side mistake on Claude Managed Agents under "invalid request" in my handler.*

Those two cases have their own codes. On Managed Agents endpoints (beta), the three situations are reported separately, with the kind named in the response's inner `error.type`:

| Status | `error.type` | Meaning |
|---|---|---|
| 400 | `invalid_request_error` | The request was malformed or missing required parameters |
| 404 | `not_found_error` | The requested resource doesn't exist |
| 413 | `request_too_large` | The request body exceeds the maximum allowed size |

So a 400 sends you to check the request's shape and required parameters, a 404 to check the resource you asked for, and a 413 to shrink the body.